A small repair that stays simple and direct, changes as little as possible, follows the patterns already in the code and breaks nothing is the goal of one example Claude Code slash command in Anthropic's plugin-dev plugin. Its prompt walks Claude from identifying the issue to finding the relevant code, proposing a fix and explaining the solution. It closes with the line "Provide code changes with file paths and line numbers." In the plugin's command-development skill, this example is the `/quick-fix` command, stored at `.claude/commands/quick-fix.md`.